SEP-1302 is a Standards Track proposal for the Model Context Protocol (MCP), titled "Formalize Working Groups and Interest Groups in MCP Governance". Its author is tadasant, it was created on 2025-08-05, and it has no sponsor. The proposal's status is Final, which means it is preserved as a historical record of the design as accepted. Changes made to the protocol after finalization do not appear in it, so the current MCP specification and its changelog are the authoritative place for requirements.